A team that already has an S3 bucket serving Enterprise Frontier Safeguards on Amazon Bedrock might consider reusing it when a Claude Platform workspace needs somewhere to keep its Sealed Safety Data. Don't point both setups at one bucket. A separate bucket, with its KMS key, is what the team creates for customer-owned storage on Claude Platform, part of the Enterprise Frontier Safeguards beta.